The S&P Global funding-digest skill extracts a set list of fields from each funding round and marks them as critical for its slide:

- `transaction_id`, needed for the Capital IQ deal link
- announcement date and close date
- amount raised
- pre-money and post-money valuations, if disclosed
- lead investors
- round type (Series A, B, C, etc.)
- security terms
- advisors
- pricing trend (up-round, down-round or flat)